The `header` location of `injection_location` is the one to enable when narrowing a Claude Managed Agents environment-variable vault credential. This optional field picks the parts of an outbound request that receive the real secret.

```json
"injection_location": { "header": true }
```

Most services read an API key from a request header, so this setting usually covers what the service needs. The body is the broader exposure surface, because request bodies are often assembled from content the agent is working with.